The `tools` method of a connected `MCP::Client`, from the Ruby `mcp` gem, returns the tools that a Model Context Protocol (MCP) server offers. Each tool has a `name`, a `description` and an `input_schema`. Calling `@mcp_client.tools.map(&:name)` yields just the names, while the following mapping turns the tools into the form passed to Claude:

```ruby
available_tools = @mcp_client.tools.map do |tool|
  { name: tool.name, description: tool.description, input_schema: tool.input_schema }
end
```